Dmitri's reporting tool stores the identifier of a custom skill, a package of company expertise uploaded for Claude. A colleague plans to extend the skill, and Dmitri asks whether the identifier will change and how anyone will tell the old content from the new.

Skill versioning answers both questions. Creating a new version keeps the same skill ID, and the update receives a version ID of its own that tracks the change. In the Anthropic Python SDK, he passes the existing `skill_id` to `client.skills.versions.create` and reads the new version's ID from `version.id`.

The Claude Cookbook's Financial Analyzer skill shows the resulting history. Its initial version covers tech, retail, financial and manufacturing benchmarks, and the new version adds healthcare under the unchanged skill ID. Messages requests reference a skill like this:

```python
{"type": "custom", "skill_id": financial_skill_id, "version": "latest"}
```